Before switching to a different Claude model, Anthropic's Building blocks workshop README advises adjusting a setting on the current one. Its test is a single prompt with five planted mistakes, run on one model at `low` and at `high`, with seconds, output tokens and missed mistakes as the points of comparison. Changing `LEVELS` to `("medium", "xhigh")` tries another pair. The setting is effort, which is generally available, and the program in `anthropics/cwc-workshops` is `05_effort.py`:

```bash
python 05_effort.py
```